Lucia builds mobile apps, and auto mode in Claude Code sometimes denies a cleanup command on her build folder. Her habit has been to type "try that again" each time, and she would like a script to send that signal for her.

A `PermissionDenied` hook, which runs when the auto mode classifier denies a tool call, can do so by returning this JSON:

```json
{
  "hookSpecificOutput": {
    "hookEventName": "PermissionDenied",
    "retry": true
  }
}
```

With `retry` set to `true`, Claude Code adds a message to the conversation saying the model may retry the tool call. The denial itself is not reversed. If her hook returns no JSON, or returns `retry: false`, the denial stands and the model gets the original rejection message. Claude Code also ignores `retry: true` for denials where the classifier produced no verdict on the action.